**My cleanup code waits until every thread in a session has sent `session.thread_terminated`. It hangs forever. What am I missing?**

Some threads aren't going to send it. In Claude Managed Agents (webhooks in beta), the ending depends on the kind of thread:

- A subagent that finishes its work goes `idle`, not `terminated`.
- An advisor thread terminates once its consultation completes.
- A workflow run's threads terminate when the server archives them, by the end of the run.
- The primary thread never produces `session.thread_terminated`, because that event is for child threads only.

Your loop is probably stuck on a finished subagent or on the primary thread. The end of the primary thread, including archiving the whole session, surfaces only as `session.status_terminated`, so watch for that event instead.